**Q: Enterprise Admin API key: which scope for creating groups and adding people to them? I assumed `write:members`.**

Groups have their own pair of scopes within Admin API user management. To create, rename or delete a group, or to add and remove its members, select `write:rbac_groups` on the Enterprise Admin API key. `write:members` is described as covering member roles, member removal, invites and sign-outs (in beta), which is a different set of actions.

For viewing groups and who belongs to them, the scope is `read:rbac_groups`. A job that compares current group membership with a list and then fixes the differences needs both, because `write:rbac_groups` doesn't grant access to the read endpoints.